# How to Read a Structured Result Safely in TypeScript (Claude Agent SDK)

With the TypeScript Claude Agent SDK, the `outputFormat` option makes `query()` return schema-validated JSON in the result message's `structured_output` field. These steps keep an application from acting on a failed run.

1. Put the `for await` loop inside `try/catch`.
2. Look at messages whose `type` is `"result"`.
3. Use the data only when `subtype` is `"success"`, `is_error` is falsy and `structured_output` exists.
4. Give `"error_max_structured_output_retries"` its own branch.
5. Treat every other result as a run that ended with an error or without structured output.

```typescript
import { query } from "@anthropic-ai/claude-agent-sdk";

const schema = {
  type: "object",
  properties: { total_count: { type: "number" } },
  required: ["total_count"]
};

try {
  for await (const msg of query({
    prompt: "Count the TODO comments in this codebase",
    options: { outputFormat: { type: "json_schema", schema } }
  })) {
    if (msg.type === "result") {
      if (msg.subtype === "success" && !msg.is_error && msg.structured_output) {
        console.log(msg.structured_output);
      } else if (msg.subtype === "error_max_structured_output_retries") {
        console.error("Could not produce valid output");
      } else {
        console.error("Run ended with an error or without a structured output");
      }
    }
  }
} catch (error) {
  console.log(`Session ended with an error: ${error}`);
}
```

Step 3 has three parts because `success` means only that the run ended without an error subtype. Such a run may still have no answer. If `is_error` is `true`, for instance because the final model request ended in an API error or a refusal, ignore any `structured_output` value on that result, whatever the subtype says.

Step 1 matters because a single-shot `query()` throws after it yields an error result. In that case the subtype branches have already executed when `catch` runs. Connection or process failures are different: they yield no result message, so the branches inside the loop never see them.